# Decision guide: which URL and credential for a Messages usage report?

Two questions settle how to request a report of an organization's Messages API usage.

## Is the integration new?

For a new integration, use `GET /v1/organizations/analytics/usage` in the Usage and Cost Analytics API. The Get Messages Usage Report endpoint, `GET /v1/organizations/usage_report/messages`, is part of the legacy Usage and Cost API. The rest of this guide is for code that still calls the legacy endpoint.

## Does the request go to the Claude API or to Google Cloud (Anthropic managed)?

**Claude API.** Send the request to `https://api.anthropic.com/v1/organizations/usage_report/messages`. The credential is an Anthropic API key, passed as a bearer token:

```
Authorization: Bearer $ANTHROPIC_API_KEY
```

**Google Cloud (Anthropic managed).** The host is `claude.googleapis.com`, and the path names the Google Cloud project and the `global` location before it reaches the endpoint's own path:

```
https://claude.googleapis.com/v1/projects/$ANTHROPIC_GOOGLE_CLOUD_PROJECT/locations/global/claudeOrganization/invoke/v1/organizations/usage_report/messages
```

Here the bearer token is a Google access token rather than an Anthropic API key, and `gcloud` prints it:

```
Authorization: Bearer $(gcloud auth application-default print-access-token)
```

## What stays the same

Both routes carry the credential in an `Authorization: Bearer` header, both end in `/v1/organizations/usage_report/messages`, and both set the API version with `anthropic-version: 2026-10-21`. Switching between them means changing the front of the URL and the token.